Every link is treated as equal in the credit system of an amateur astronomy app: one link read by Claude, one credit. Members soon learn that a credit buys either a short observing note or an entire journal article, and the developer's margins wobble.

The app reads links with the web fetch tool on the Claude API. Fetching has no additional charge, so cost is the standard token cost of the content, and token use rises with size:

- An average webpage (10 kB) uses about 2,500 tokens.
- A large documentation page (100 kB) uses about 25,000 tokens.
- A research paper PDF (500 kB) uses about 125,000 tokens.

A paper therefore consumes roughly fifty times the tokens of an ordinary page. The developer can weight credits by content size and set the `max_content_tokens` parameter to limit what a single fetch brings in.